**Q: I assumed an MCP Server was only a bundle of tools for Claude. Is there anything else inside one?**

Tools are one of three things. In the Model Context Protocol (MCP), an MCP Server contains tools, prompts, and resources. Tools are the functions that Claude calls to accomplish tasks, each made of a schema and a function, such as `get_repos` in a GitHub MCP Server. Prompts and resources sit alongside them in the same server. When the MCP Client, which is your own server, connects to two MCP Servers, each of those servers holds its own tools, prompts, and resources and calls its own outside service.